Mechanics using a bicycle repair app complain that a question about chain tension comes back with background on how drivetrains work. The app runs on Claude Sonnet 5, and its developer has been trimming answers in code after they arrive.

Prompting handles this more directly. To decrease Claude Sonnet 5's verbosity in general, the developer can add:

```text
Provide concise, focused responses. Skip non-essential context, and keep examples minimal.
```

Over-explaining is a specific kind of verbosity, and extra instructions in the prompt can target it. The form of those instructions matters. Positive examples, such as a sample mechanic's question paired with a suitably short answer, tend to be more effective with Claude Sonnet 5 than negative examples or instructions telling the model what not to do. So the developer should show a few good short replies instead of listing forbidden habits.